To keep a pane of uncommitted changes current, a Claude Code plugin listens to events across the engine. Tool activity reaches it through `tool.call` of `Edit`, `Write`, `NotebookEdit`, `Bash` and `PowerShell`, and commands through `command.run` of `diff`, `clear` and `resume`. Drawing uses `ui.render` of `PromptHint` and `Pane`, while interaction uses the pane's `ui.close`, `ui.scroll`, `ui.focus` and `ui.key`. It also hooks `session.start`, `turn.complete` and `prompt.submit`. That plugin is the diff mod, whose parts live under `hooks/` and whose module is `hooks/register.ts`.